**`search_result` blocks: who provides the text**

A Claude API `search_result` block contains text that the developer provides. Despite the word "search" in the name, the content comes from the application: it retrieves the passage by its own means and places that passage in the block. Claude receives the supplied text as part of the request, and whatever it cites is returned on the text blocks of the response. In the Anthropic Go SDK, that cited text appears in each `TextBlock`'s `Citations` field.